**Q: My assumption is that if the launch-your-agent skill can't hook up a connector during the session, Claude just leaves that feature out of the first version. Correct?**

No. Anthropic's launch-your-agent skill for Claude Code, which helps founders build on Claude Managed Agents, rules out two responses when a connector can't be wired yet: dropping the capability, and pretending it exists. The instruction to Claude is "Mock it, visibly." With a mock in place, v0, the first scoped version of the agent, already behaves as if the connector were there. When the real connector arrives, the later version is a swap rather than a redesign. The skill's mock-connectors reference sums up the approach in its title: "design now, wire later."